`quickdesign spy brand-ads` is one of the commands the QuickDesign skill has Claude run after adding a brand to Spy Brands, QuickDesign's competitor ad library. The skill's example uses the ID of the newly registered brand:

```bash
quickdesign spy brand-ads <new-id> --status active --sort most_impressions --human
```

The instruction is to continue with whatever the user originally asked for, so the follow-up could instead be `spy best-ads` or a Brand DNA scrape.